# Troubleshooting: Claude Code can't sign in to an OAuth MCP server behind a gateway

**Symptom.** A remote MCP server uses OAuth and sits behind a proxy or gateway that demands a header such as `X-API-Key`. Sign-in fails because the OAuth requests arrive without it.

**Check the version.** Signing in through the proxy needs Claude Code v2.1.299 or later.

**Configure the proxy's header.** Use the name the proxy reads, and supply it with the `--header` flag, the `headers` field, or a `headersHelper` (a command that generates headers at connection time). When managed MCP or a plugin supplies the server, ask your administrator or the plugin's author to add the header.

**Remove any `Authorization` header.** A configured `Authorization` header becomes the server's credential, and Claude Code then doesn't fall back to OAuth for that server.

**Sign in from your shell:**

```bash
claude mcp login my-server
```

Claude Code attaches the configured headers, apart from `Authorization`, to sign-in, token refresh, and token revocation requests bound for the server's origin, meaning the scheme, host, and port in its `url`.

**If sign-in is still blocked,** two places remain, and both need the person who runs the gateway:

* The browser shows the gateway's error instead of the authorization page. Your browser doesn't send the configured headers, so the gateway has to let that page through without the header.
* The authorization server is on another origin, behind a gateway that also requires the header. That gateway has to let OAuth requests through without it.

**If the server's standard discovery endpoints error,** or you want discovery routed through an internal proxy, bypass the default chain by setting `authServerMetadataUrl` in the server's `oauth` object in `.mcp.json`:

```json
"oauth": {
  "authServerMetadataUrl": "https://auth.example.com/.well-known/openid-configuration"
}
```

The URL must use `https://`, and its `scopes_supported` replaces the scopes the upstream server advertises.